Claude Tag won't search the workspace, look up people or channels, or read channels other than the one it's in while a Slack channel includes a guest. This holds even under **Full access**, the broadest value of **How should Claude work in channels with guests**. The results could include content the guests can't see in Slack, which is also why Claude doesn't search private channels. Ask from a channel without guests to have Claude search, look someone up or read another channel.